**At what point can I read the request ID of a streamed response?**

*I use `client.messages.stream()` in the Anthropic TypeScript SDK and want the ID for tracing. Is it on the final message, and must I wait for the end?*

It's on the stream object, as `stream.request_id`, with no leading underscore. A message assembled from a stream has no `_request_id`, the property that a non-streaming `client.messages.create()` result carries.

You can read it at either of two moments: inside a `text` event handler while output is arriving, or after `finalMessage()` resolves:

```typescript
const stream = client.messages.stream({
  max_tokens: 1024,
  messages: [{ role: "user", content: "Hello, Claude" }],
  model: "claude-opus-5-6"
});
await stream.finalMessage();
console.log(stream.request_id);
```

This applies to the `stream()` helper. Requests made with `stream: true` are a separate case.